# Four misconceptions about Microsoft Entra tokens and the Claude API

Workload Identity Federation (WIF) lets an Azure workload exchange an identity token for an Anthropic access token, provided the token matches a federation rule. These beliefs lead to wrong configurations, mostly on Azure Kubernetes Service (AKS).

**"With Entra Workload Identity, the rule inspects the token file mounted in my pod."** On the Entra-mediated path, it does not. The workload makes two hops. It redeems the projected Kubernetes token at `https://login.microsoftonline.com/<TENANT_ID>/oauth2/v2.0/token` using a federated `client_credentials` grant, and it gives the resulting Entra access token to the Anthropic SDK as the identity token. Write the rule against the claims of that Entra token.

**"An AKS pod has to go through Entra."** A pod may instead present its Kubernetes-projected service account token straight to Anthropic, using WIF with Kubernetes. The registered issuer is then the AKS cluster's OIDC issuer, and the Entra tenant is not what Anthropic trusts on that path.

**"Every Entra token lasts a day."** Up to 24 hours between `iat` and `exp` describes managed identity tokens. Tokens from the AKS `client_credentials` exchange default to a random 60- to 90-minute window. A tenant token-lifetime policy or Continuous Access Evaluation can extend it, so subtract `iat` from `exp` in a decoded token and compare the result with the issuer's `max_jwt_lifetime_seconds`.

**"The caller's client ID is always in `azp`."** The claim name depends on the token version. A v1.0 Entra token stores the client ID in `appid`, not `azp`. A federation rule that matches on a claim absent from the token never passes, so an `azp` rule denies every v1.0 token.